**Q: Our AI pilots worked. What does it actually take to roll AI out across a whole life sciences company?**

Anthropic's Enterprise AI Transformation Guide for Life Sciences covers this in Step 3, titled "Scale impact." According to the guide, moving from successful pilots to organization-wide adoption takes three things. The first is structured training that builds real capability. The second is centers of excellence, meaning specialized teams dedicated to sustaining and expanding AI capability, and these need to include scientific domain experts. The third is governance that scales with adoption while protecting patient safety and compliance.